**I linked our AWS account to the wrong Anthropic organization while setting up Claude user profiles for Amazon Bedrock. I assume I just unlink it and link it again?**

That isn't something you can do on your own. Unlinking an account or project isn't self-service, and the Verification Portal turns away an account that another organization already has linked, so a second attempt from the correct organization is refused. To move the link, get in touch with your Anthropic account team. The same route applies to a Google Cloud project linked for Claude Models on Google Cloud (Google managed). For future links, settle the organization first. If you also serve end customers on the Claude API, the right one is the organization that serves them there, since it should hold all your user profiles.